A provisioning script at a game studio sometimes dies halfway and gets rerun from the top. Aiyana, who maintains it, added a local text file that records which workspaces already had the studio's workload identity federation rule switched on, so that a rerun would skip them.

That bookkeeping is unnecessary for this step. The Claude API's Add Federation Rule Workspace endpoint, `POST /v1/organizations/federation_rules/{federation_rule_id}/workspaces`, is idempotent, which means that repeating the call is safe. If the rule is already enabled for the workspace named in `workspace_id`, the call returns the existing enablement. Aiyana can delete the tracking file and let the script send the request every time it runs, using its OAuth access token with the `org:admin` scope. An archived rule is still rejected with HTTP status 400.